Guests at a ski resort report lost gloves and phones in many languages. The resort's developer runs each report through a separate translation step first, assuming that Claude reads only English until some option is set. That assumption is wrong. Multilingual support is always on in both APIs that offer it, the Messages API and Managed Agents, and it covers every Claude model. A German report can go to Claude Opus 5.6 exactly as written. What remains is to name the output language in the system prompt, as in this Python call to the Messages API:

```python
import anthropic

client = anthropic.Anthropic()

message = client.messages.create(
    model="claude-opus-5-6",
    max_tokens=1024,
    system="Summarize the lost-item report in French, whatever language it is written in.",
    messages=[{"role": "user", "content": "Ich habe am Lift einen roten Handschuh verloren."}],
)

print(message.content)
```